Two coworkers can open the same app and find different options: one may have web search, folder work or Code (the software development area) while the other does not. The differences come from the organization's settings and from each person's computer. The organization's owner is the person to ask about anything absent. This variation is normal for Claude Desktop when it is connected to Claude for Government.